Teams that build natively on GCP and want Claude Code usage charged pay-as-you-go through their Google Cloud billing should look at Google Cloud's Agent Platform, which was previously called Vertex AI. On this route, GCP credentials are the authentication method and GCP Billing is where cost is followed. Cloud Audit Logs and IAM roles serve as its enterprise features, and multiple GCP regions are offered.